**Why a Claude request costs 10 percent more on Agent Platform**

A price 10 percent above the global rate on Claude Models on Google Cloud (Google managed) comes from the endpoint type. For Claude 4.5 and later models, both the multi-region and regional types carry that premium over the global endpoint. Switching a Claude Sonnet 4.6 client's region from `"global"` to `"eu"` or `"europe-west1"` therefore raises the cost by 10 percent. Infrastructure costs for dedicated regional capacity are the reason behind the premium on regional endpoints.